**I ticked three models in the limits form. Do I add their daily tokens together?**

*Claude Models on Google Cloud (Anthropic managed), Request higher limits form in the Claude Console. My plan was to sum yesterday's totals.*

That would be off in two ways. First, **Input** and **Output** under **Peak tokens per minute** want your busiest minute, not a day's total. Second, the values apply to each model chosen in **Which models?**, so don't combine them. If each of the three peaks at 200,000 input tokens per minute, enter 200,000.

Subtract tokens read from the cache before filling in **Input**. For most models, those don't count toward input-token limits, a behavior called cache-aware ITPM (input tokens per minute). A model that needs different figures gets them in the next field, the free-text one.